The three-arm protocol has one precondition: the project must already have an eval. Given that, it treats a Claude API preserved-thinking migration as an A/B/C experiment. Arm 1 is the harness as it stands today. Arm 2 is that same harness with `drop_block`, the behavior that drops `thinking` blocks invalidated by edits to earlier content instead of failing the request. Arm 3 is the harness after its fixes, also with `drop_block`. Preserved thinking, where each block's `signature` records the conversation behind it, applies to models such as Claude Fable 5.1 and Sonnet 5.5 and later.